**I run two Claude Code sessions side by side on my Mac. Can one of them find out when the other has finished, without checking over and over?**

It can, using `notify_when_idle`, which Claude Code 2.1.236 added to cross-session `SendMessage` (the tool that sessions use to message one another). It asks another Claude Code session on the same machine to send a single notice the next time that session goes idle. The feature is opt-in, so it applies only when requested. It is one-shot, meaning one request produces one notice. No polling is involved. The 2.1.236 release lists it for macOS and Linux, which covers your setup.